Raw exception text from an automation library keeps landing in the transcript of a bike-shop parts ordering agent on `claude-sonnet-5`: long, cryptic, and sometimes containing a temp directory. The Python developer lets exceptions escape from her driver's members, the methods that perform browser actions for the SDK's browser toolset class (beta, Python and TypeScript).

An uncaught exception reaches Claude as `ClassName: message`, and the SDK doesn't hide local paths in a member's error text. The recommended pattern is to catch the exception inside the member and raise `ToolError` with wording she chose:

```python
try:
    click_on_page(input)  # her own automation code
except Exception:
    raise ToolError("The add-to-cart button could not be clicked.")
```

Claude then reads that sentence as an error result, and the run continues. A TypeScript driver does the same thing by throwing `ToolError`.